**Bitrise MCP: mobile CI/CD through an AI assistant**

Bitrise MCP is a plugin listed in the Claude marketplace on claude.com. It is used to set up and manage mobile CI/CD on Bitrise. CI/CD stands for continuous integration and continuous delivery, the practice of building, testing and releasing software through an automated pipeline. With the plugin, a user can build, test and distribute apps from an AI assistant. Four kinds of app are named: iOS, Android, Flutter and React Native.

The component behind the plugin is the Bitrise MCP Server, where MCP refers to the Model Context Protocol. The marketplace listing says that this server gives AI assistants "secure, full access to the Bitrise mobile CI/CD platform" and that the entire mobile delivery pipeline can be managed conversationally.

Five areas of work are described for the server:

1. Registering and configuring apps.
2. Triggering and monitoring builds.
3. Managing artifacts and caches.
4. Orchestrating pipelines.
5. Shipping releases to the App Store and Google Play.

The plugin exposes its functions as tools, which are named operations that the assistant can call. Several of the listed tools match these areas. Builds are stopped with `abort_build`, and pipelines have a separate counterpart, `abort_pipeline`. Cache management is represented by `delete_all_cache_items`. The list also includes `create_outgoing_webhook` for webhooks. The listing page offers an "Add to Claude" link for the plugin.